Agent configuration and environment configuration are mandatory for every scheduled deployment, the beta Claude Managed Agents feature that starts sessions on a cron cadence. They are passed together with the `schedule`, which is named `Schedule` in the C# and Go SDKs. Beyond those, a deployment optionally accepts files, GitHub, memory stores and vaults. One condition applies to the optional items: `file` and `github_repository` resources work only with a cloud environment.